**Decision guide: who should take a sub-task in a Managed Agents multiagent session?**

In Claude Managed Agents (beta), a lead agent delegates to a roster: agents listed by ID in the `predefined_agents` list of its `multiagent` block, plus `{"type": "self"}` for copies of the lead. The nature of the sub-task decides where it goes.

| Sub-task | Assign it to |
|---|---|
| Reading-heavy, independent question | A cheap worker, for example "Web researcher" on `claude-haiku-5-5` |
| More such questions than a few spawns can cover | A workflow run that gives each question to that worker |
| Sub-analysis needing the lead's full capability | A copy of the lead |
| Work requiring a distinct skill | A dedicated specialist agent |
| Independent passes over the same code change | One reviewer agent, spawned several times |
| Planning, verification, synthesis | The lead, for example on `claude-opus-5-6` |

**Choose a worker when volume is the problem.** The lead and the worker are both created with `client.beta.agents.create(...)` in the Python SDK. The lead's `system` prompt names the worker and tells the lead to send one self-contained task per spawn, several at once. It also gives the condition for switching to a workflow run, the mechanism suited to work with many pieces.

**Choose specialists when skills differ.** Reviewing concurrent code and writing tests are different jobs. Each gets its own agent, with a model picked for it, a narrow `system` prompt and only the tools it needs. Add each specialist's ID to the roster beside `self`.

**Choose repeated spawns when the skill is the same.** A single roster entry can be spawned many times, each time in a separate thread with its own context. A lead that wants independent reviews of a change sends an identical brief to several threads of one read-only reviewer, with no duplicate agent definitions.